Sometimes a Model Context Protocol (MCP) server cannot resolve a prompt template until it has more input than the first `prompts/get` request supplied. Specification version 2026-07-28 handles this through multi round-trip requests: the client sends the request again with `inputResponses` among the parameters, adding `requestState` whenever the server supplied it. The optional server reply that signals this need for further input is called `InputRequiredResult`.